`LOW`, `MEDIUM`, `HIGH`, `XHIGH` and `MAX` are the constants of `OutputConfig.Effort`, the effort scale in the Claude API Java SDK. One of them is placed in an `OutputConfig` on the request. Used together with adaptive thinking, the mode recommended for Claude 4.6+ models in which Claude decides when and how much to think, the chosen level gives control over cost and quality.

```java
.thinking(ThinkingConfigAdaptive.builder().build())
.outputConfig(OutputConfig.builder().effort(OutputConfig.Effort.LOW).build())
```